**One-off override of host and timeout**

*For a single test call I want a different URL and a 42-second limit. I was about to mutate our global `AnthropicClient` and reset it later. Better idea?*

Leave the global client alone and chain `WithOptions` in front of the call. In the Anthropic C# SDK, it applies a modified configuration temporarily:

```csharp
var message = await client
    .WithOptions(options =>
        options with
        {
            BaseUrl = "https://example.com",
            Timeout = TimeSpan.FromSeconds(42),
        }
    )
    .Messages.Create(parameters);
```

`parameters` is your `MessageCreateParams`, and `TimeSpan` needs `using System;`. The original client or service isn't affected by `WithOptions`, so there is nothing to reset, and other code that uses `client` keeps its existing base URL and timeout.